Wen is writing a script that groups agents by creator and matches each creator against the company's current list of AWS identities. The IT team renames accounts from time to time, and he wants the match to survive that.

In Claude Managed Agents on Amazon Bedrock (beta), the agent object's `created_by` field identifies the caller that created the agent. When its `type` is `iam_user_actor`, meaning an IAM user, it has two identifiers. The `arn` is the IAM user's ARN at the time of the request. The `iam_user_id` is the user's unique ID. Renaming the user changes its ARN and not its ID, so a recorded `arn` may no longer match the user's present one.

For the `iam_user_actor` case, Wen therefore matches on `iam_user_id` and shows `arn` only as a historical label. His script also allows for `created_by` being null when no creator was recorded.